**I ran `npm update -g` and Claude Code is still behind. Why?**

*That's how I refresh all my global packages. Shouldn't it pull the newest Claude Code?*

It may not. `npm update -g` stays within the semver range (the span of allowed version numbers) from your original install, so it can leave you short of the newest release. Upgrade an npm installation of Claude Code by running the install command again with the `@latest` tag:

```bash
npm install -g @anthropic-ai/claude-code@latest
```

Run it without `sudo`. One caution applies if the installation sits on storage shared by several machines: this in-place upgrade deletes the previous binary, which sessions on the other machines may still be running.